The asset-comps writing style guide in Anthropic's anthropics/life-sciences repository (`asset-comps/references/04-writing-style.md`) distinguishes inline markdown links from numbered reference lists and prefers inline links for four kinds of content. These are quantitative data that readers may want to verify immediately, clinical trial results and endpoints, regulatory approvals and dates, and competitive claims about stage, timing or efficacy. An inline link takes the form `[descriptive claim text](source_url)`, so the citation sits on the claim itself.